**Commenting on a page of a file Claude made in a Cowork project**

*Can I point at a page and say "fix this"? My Word file only shows text.*

Yes, if your organization deploys Claude Desktop with its own model provider and has turned on the project coordinator. For a PDF, Word document or PowerPoint presentation that Claude made in a thread, open the file, click the page, and describe the change. Word documents open as text, so select **Layout** first.

With its own model provider but no project coordinator, the behavior differs: **Files** in a project on your computer shows the pages of Word, Excel and PowerPoint files once Claude's workspace is set up there.